**Jackson version checks in the Anthropic Java SDK**

Jackson, the Java JSON library, was the subject of changes in two early releases of the Anthropic Java SDK. Version 0.7.0 (2025-03-06) began detecting binary-incompatible Jackson versions. Version 0.9.0 (2025-03-25) made the client throw on an incompatible Jackson version, and that release also added support for a lower Jackson version.